While tidying duplicated code, Sofia notices that her AWS and Google Cloud clients each keep their own list of request headers. She would like one constant for whatever the two have in common.

Three headers are identical when calling the Managed Agents Update Deployment endpoint (`POST /v1/deployments/{deployment_id}`, which changes a configured agent deployment) on Claude Platform on AWS and on Google Cloud (Anthropic managed):

```bash
-H 'Content-Type: application/json' \
-H 'anthropic-version: 2026-10-21' \
-H 'anthropic-beta: managed-agents-2026-04-01'
```

The endpoint is in beta, and `managed-agents-2026-04-01` is the beta value sent on both clouds. Authentication stays outside Sofia's shared constant: AWS uses SigV4 signing plus the `x-amz-security-token` header, while Google Cloud uses an `Authorization: Bearer` token from `gcloud`. The `anthropic-workspace-id` header also belongs to the AWS side, since Google Cloud carries the workspace in the URL.